The kind of material Claude cites decides which type the Anthropic C# SDK returns. A PDF passage is located by `StartPageNumber` and `EndPageNumber` on a `CitationPageLocation`. Plain text is located by `StartCharIndex` and `EndCharIndex` on a `CitationCharLocation`. For a custom content document, `StartBlockIndex` and `EndBlockIndex` come on a `CitationContentBlockLocation`. A `search_result` block is identified by `Source` on a `CitationsSearchResultLocation`. All four carry the cited words in `CitedText`.